A backend developer spends most of the day in the terminal with Claude Code and keeps switching to a browser tab to check the team's to-do list, reassign a ticket, or see how a project is moving. She would like to do that tracking without leaving the command line.

The Asana plugin covers this. It lives under `external_plugins/asana` in the `anthropics/claude-plugins-official` GitHub repository. Asana is a work management platform for tasks, projects and goals, and the plugin connects Claude Code to Asana's V2 MCP server. Once connected, she can create and manage tasks, search projects, update assignments and track progress directly from her terminal.

A one-time setup comes first, either by running `/asana-setup` inside Claude Code or by following the manual steps. The repository's README also tells users to make sure they trust a plugin before installing, updating or using it.